`https://platform.claude.com/workspaces/default/agents/sessions/<session ID>` is the address of a Claude Managed Agents session's trace. The last path segment is the session's ID, available in Ruby as `session.id` after `client.beta.sessions.create` returns. The `default` segment is correct only when the API key belongs to the Default workspace. For a key in any other workspace, that segment must be replaced by the workspace ID.

```ruby
puts "Trace: https://platform.claude.com/workspaces/default/agents/sessions/#{session.id}"
```